**Q: One tool call per message, right?**

No. A single assistant message from the Claude API can request several tool calls. The Claude Cookbook tutorial on Programmatic Tool Calling (November 24, 2025) shows this in its regular tool calling run with `claude-sonnet-4-6`. One response contained seven content blocks. Block 1 was text, in which Claude said it would calculate approved travel expenses and identify who exceeded $5,000. Blocks 2 through 7 were six tool use blocks, each calling `get_custom_budget`, a mock tool that checks for a custom travel budget, with a different `user_id`. The previous response in the same run held nine blocks: one text block and eight `get_expenses` calls.